**Briefing: personal connectors for Claude Tag in Slack channels**

On September 24, 2026, Anthropic's Claude changelog announced a beta feature under the title "Use your own connectors with Claude Tag in channels." Claude Tag, itself in beta, can now draw on a person's own connectors when that person makes a request in a Slack channel. A connector here means a link to one of the person's own tools or accounts.

**What counts as a personal connector.** Anthropic gives three examples: a user's calendar, a user's drive, and a user's accounts in the CRM (customer relationship management system). Claude Tag uses these for a request their owner makes, and nobody else can use them. A colleague in the same channel cannot call on another person's calendar or drive through Claude.

**How the first use works.** Claude does not start using a personal connector unannounced. When one of a user's requests needs one of that user's connectors, Claude asks the user the first time, and then it uses the connector in the Slack thread.

**Who had it at announcement.** The September 24, 2026 entry described the feature as rolling out on Team plans, with Enterprise plans to follow. The changelog lists the account type as Team, the surface as Slack, and the feature area as Plugins.